Diego, an engineer on a Team plan, has spent an hour editing his local Claude Code settings to get a nightly documentation check running in the cloud. Nothing he changes makes the terminal command available.

He wants a cloud scheduled task, a saved Claude Code job that runs automatically (research preview), created with `/schedule`. An Owner has turned scheduled tasks off for his organization, and local configuration can't override that. On Team and Enterprise plans, an Owner controls the feature with the **Scheduled tasks** toggle at **Organization settings > Capabilities > Remote sessions**. Diego's step is to ask an Owner whether they can turn it on.

The symptom differed in older releases. Before Claude Code v2.1.227, `/schedule` still appeared while the toggle was off, and claude.ai rejected the task when Claude tried to create or run it.